Imagine a printed workflow whose phase name runs to 80 characters while the run's event lists one of 64. In Claude Managed Agents (beta) that difference alone is expected, because `workflow_run.created` trims names at 64 characters. Names that truly disagree are another matter: the dynamic workflow then counts as not obtained. The comparison is needed because the agent rewrites the workflow from what it holds in context when asked to print it, producing its own copy with no standing as a record of the run.